**My tool input passed the Zod schema, yet the string inside was clearly chopped. How did that reach `run()`?**

Schema validation cannot tell you whether Claude finished writing the input, because cut-off input can still validate. The signal for completeness is the turn's `stop_reason`. In a streaming beta tool runner in the TypeScript SDK (`client.beta.messages.toolRunner` with `stream: true`), let a turn containing a `tool_use` block proceed only on `tool_use` or `pause_turn`, and leave the loop otherwise:

```typescript
class TruncatedToolInput extends Error {}

// inside the outer loop over the runner
const message = await messageStream.finalMessage();
const hasToolUse = message.content.some((b) => b.type === "tool_use");
if (message.stop_reason === "refusal") break;
if (hasToolUse && message.stop_reason === "end_turn") break;
if (hasToolUse && message.stop_reason !== "tool_use" && message.stop_reason !== "pause_turn") {
  throw new TruncatedToolInput(`tool input cut off by ${message.stop_reason}`);
}
```

Exiting here happens before the runner executes the tool. `@anthropic-ai/sdk` releases before 0.121.0 would otherwise run that turn's tools.